**Worked example: adjusting a Claude Code session from the keyboard**

Priya starts a refactoring session in Claude Code with the default keybindings and one custom block in `~/.claude/keybindings.json`:

```json
{
  "bindings": [
    { "context": "Chat", "bindings": { "meta+g": "command:compact" } }
  ]
}
```

She wants to reuse an earlier prompt. Up (`history:previous`) steps to the previous history item and Down (`history:next`) steps to the next. The prompt is far back, so she opens history search with Ctrl+R (`history:search`).

Before sending it she sets up the session from the chat input, where the `Chat` context applies. Meta+P (`chat:modelPicker`) opens the model picker, and Shift+Tab (`chat:cycleMode`) cycles through the permission modes. Meta+T (`chat:thinkingToggle`) toggles extended thinking.

The task is hard, so she presses Shift+Up. That runs `chat:increaseEffort`, which moves the current session to the next higher effort level. Ctrl+X = and Ctrl+X Ctrl+= do the same. For the routine cleanup that follows she steps back down with `chat:decreaseEffort`, bound to Shift+Down, Ctrl+X -, Ctrl+X Ctrl+- and Ctrl+X Ctrl+_. She also toggles fast mode with Meta+O (`chat:fastMode`).

One of her prompts contains the `ultracode` keyword. Meta+W (`chat:workflowKeywordToggle`) dismisses the keyword in the current prompt, and the same action restores it.

Late in the session she presses Meta+G, and Claude Code runs `/compact`. This comes from her custom block: the `command:<name>` action runs the slash command `/<name>`, and it has no key until one is assigned.